**Do I need a long design brief to get nicer graphics from Claude Opus 5.6? Its dashboard mockup came out very plain.**

A short line can be enough. Claude Opus 5.6 keeps visual work such as artifacts, webpages and 3D scenes simple unless you ask for more. In Anthropic's testing, even a simple prompt made a large difference:

```text
Make visuals look better.
```

Place it in the `user` message that asks for the mockup. It improved most visuals, with illustrations and graphics gaining the most. Budget for the trade-off: about 15–40 percent more output tokens, and requests that take considerably longer.